Chen added a line to his Claude Code plugin's manifest and saw no change in behavior. Nothing crashed either, so he can't tell whether the setting was misspelled or simply has no visible effect.

Claude Code ignores unknown manifest fields at load time, which is why the extra line passes quietly. `claude plugin validate <path>` brings it to light by printing this message when the manifest has a field the schema doesn't define:

```text
Unknown field '<key>'
```

Chen can remove the field, or use the name that the message suggests. The message is a warning. It fails validation only when the command runs with `--strict`, so if he wants a stray or mistyped field to fail his check before a release, he adds that flag.